**Finding a block that was cut off**

A turn can come back unfinished even with automatic resuming, for example after it reaches the resume limit. Code that looks for the truncated block in the message's `content` will not find it. With `BetaAutoResumeMiddleware` in the Anthropic Python SDK, a cut-off block from a turn that was not resumed is placed in `incomplete_content`.

Callers of `parse()` or `stream()` should check for a missing parsed result too. Unless a complete text block preceded the cut, an answer that remains truncated leaves `parsed_output` set to `None`.